Branch librarians in a city library system sometimes tweak or remove Claude in their Slack channels, and the central developer wants a per-channel history showing when each one began, changed and ended. So far he polls current settings hourly and compares snapshots.

The Activity Feed supplies this history for Claude Tag, where "agent" means a Slack channel or workspace. `ccr_agent_created` is recorded at setup, `ccr_agent_updated` when a setting changes, and `ccr_agent_deleted` when the channel or workspace is removed. All three hold the `cagt_`-prefixed agent ID in `agent_id`, so grouping on that field gives one history per channel or workspace.

Edits from claude.ai and from the Claude Tag API (beta, Claude Enterprise organizations only) both record these events, provided the Compliance API is on for the organization when the change happens.